The scheduled task behind a custom Claude for iOS widget may go on running after you remove the widget from the Home Screen, sign out, or delete the Claude app. Three actions stop it: asking Claude, deleting the task under Scheduled, or deleting the widget. Deleting the widget has two exceptions, since it doesn't stop a task in a project or a task you made yourself. Custom widgets, built by Claude in a chat, are in beta on the Pro, Max, and Ultra plans.